**Questions and answers about adding Todoist to Claude**

*Where is the Todoist plugin found?*
It has a listing in the Claude marketplace at claude.com/marketplace/plugins/todoist. An "Add to Claude" link on that page is the way to add it.

*How does the listing summarize the plugin?*
It uses a single line: "Search, complete, and manage your tasks in Todoist".

*What is the plugin meant to help with?*
According to the listing, it allows Claude to assist a user with managing productivity and with time blocking. The means it names are searching the user's current tasks, completing those tasks, and general task management in Todoist.

*Is every tool tied to tasks, projects, comments or sections?*
No. Eight of the plugin's listed tools, which are its named operations, fall outside those four groups. They are `search`, `fetch`, `fetch-object`, `delete-object`, `find-activity`, `get-overview`, `list-workspaces` and `manage-assignments`.

*Which listed tool has "delete" in its name?*
Only `delete-object` does.

*Are `fetch` and `fetch-object` the same entry?*
The Todoist listing shows them as two separate tools.

*Do workspaces and assignments have tools of their own?*
Each has one tool named for it, `list-workspaces` for workspaces and `manage-assignments` for assignments.